**`CLAUDE_CODE_TMUX_TRUECOLOR` in Claude Code**

`CLAUDE_CODE_TMUX_TRUECOLOR` allows Claude Code to produce 24-bit truecolor output inside tmux. Without it, Claude Code clamps output to 256 colors whenever `$TMUX` is set, since tmux passes truecolor escape sequences through only if configured to. First add this line to `~/.tmux.conf`:

```
set -ga terminal-overrides ',*:Tc'
```

Then give the variable any non-empty value:

```bash
export CLAUDE_CODE_TMUX_TRUECOLOR="1"
```

It differs from most on/off variables: `0` and `false` still allow truecolor. Restoring the 256-color clamp requires unsetting the variable.